A developer building a houseplant-care assistant has a session ID in hand and a question about yellowing leaves to try. She knows the sentence that she wants to send, but not how to package it on the command line.

In the `ant` CLI, a message to a Claude Managed Agents session is sent as an event object. `ant beta:sessions:events send` takes it in the `--event` flag. The object has `type: user.message`, and its `content` is a list of blocks, so her sentence goes inside a block of type `text`:

```bash
ant beta:sessions:events send \
  --session-id session_01JZCh78XvmxJjiXVy3oSi7K \
  --event '{type: user.message, content: [{type: text, text: "Why are my fern leaves turning yellow?"}]}'
```

Single quotes pass the object through the shell as one argument, and double quotes wrap the text itself. `--session-id` is the `id` that `ant beta:sessions create` returned.